**Style rules for request options in our Claude API code (TypeScript)**

Methods in the Anthropic TypeScript SDK accept request options as their last argument. Three of them look alike and behave differently, so our codebase follows these rules.

**Rule 1: never use `body` to add a field to a Messages call.** The option becomes the entire request body. The call below loses both `model` and `messages`:

```typescript
// Wrong: body overwrites the parameters
client.messages.create(
  {
    max_tokens: 1024,
    messages: [{ role: "user", content: "Hello, Claude" }],
    model: "claude-opus-5-6"
  },
  { body: { baz: "undocumented option" } }
);
```

**Rule 2: put an untyped field beside the typed ones.** Mark it with `// @ts-expect-error` and give the reason in the comment:

```typescript
client.messages.create({
  max_tokens: 1024,
  messages: [{ role: "user", content: "Hello, Claude" }],
  model: "claude-opus-5-6",
  // @ts-expect-error baz is not yet public
  baz: "undocumented option"
});
```

This placement fails silently on `DELETE` requests and on methods that have no query or body parameters of their own, where `query` or `body` is the intended route.

**Rule 3: write `query` in full.** It stands in for every query parameter that the method would otherwise send, so list those parameters again next to the new one.

**Rule 4: send extra headers through `headers`.** Neither `query` nor `body` is the place for them.

**Rule 5: choose a comment or a cast for untyped response properties.** Both `// @ts-expect-error` on the response object and a cast to the required type give access to a property that the SDK's types don't declare.